**Q: Artifact read failed in Claude Code with a claude.ai login error, and it says the credential is injected by the session's host environment. I figured I could swap it out mid-session. How?**

You can't change it in that session. When the `Artifacts need a claude.ai login` error says the credential is injected by the session's host environment, the way forward is to start a session that is signed in to claude.ai.

This differs from another form of the same error. If the message names a credential that takes precedence, such as `ANTHROPIC_API_KEY` or an `apiKeyHelper` setting, you remove it as the message says and run `/login`. A host-injected credential can't be replaced from inside the session.